Mid-conversation system messages and mid-conversation tool changes share one model list but differ in status. The first feature, which appends `role: "system"` instructions to a Claude Messages API conversation, is stable. The second, which offers or withdraws tools between turns, is in beta. Both run on `claude-fable-5-2`, `claude-mythos-5-2`, `claude-fable-5-1`, `claude-mythos-5-1`, `claude-fable-5`, `claude-mythos-5`, `claude-opus-5-6`, `claude-opus-5-5`, `claude-opus-5`, `claude-sonnet-5-6`, `claude-sonnet-5-5`, `claude-haiku-5-5` and `claude-opus-4-8`.